A smaller team that wants to subscribe on its own and configure Claude Code across the whole organization can do so with server-managed settings, which come with Claude for Teams. The same self-service plan also covers SSO (single sign-on), billing management, admin tools, and collaboration features. Smaller teams are the audience that Claude for Teams suits best.